**Q: We're moving people from one organization to another in Claude Desktop with automatic import on. Lots of them turned on optional plugins from our marketplace. Will everyone have to click through reinstalling those?**

Not if the marketplace is set up the same way on both sides. In Claude Desktop v2.42304.0 (2026-10-15), the managed setting `claudeAiImport.automatic3pImport` began to also reinstall, without asking, the optional plugins that a user had switched on.

The condition is that the plugins come from an optional `allowedPluginMarketplaces` entry with the same source in the old and the new organization. Any such entry qualified. Before the move, check that the new organization's configuration has an optional entry whose source matches the old one. The reinstall covered the plugins that each user had switched on.